**Router never matches the memory tool**

*My tool router compares the block's `name` with `memory_20250818`, and Claude's memory calls fall through to the default branch. What am I missing?*

`memory_20250818` is the `type` in your request's `tools` entry. In the call that Claude sends back, `name` is `"memory"`. A memory call is a `tool_use` block with an `id`, that `name`, and an `input` object. For a `view` call, `input` carries `command` and `path`:

```json
{
  "type": "tool_use",
  "id": "toolu_01D5E6F7G8H9I0J1K2L3M4N5",
  "name": "memory",
  "input": {
    "command": "view",
    "path": "/memories/customer_service_guidelines.xml"
  }
}
```

Match on `"memory"`, then let your handler branch on `input.command`. Before opening anything, confirm that the path is inside `/memories`.